While retiring an old project team, a platform engineer named Mei asked for three people and one automation account to be taken out of its group in Claude. The request failed, and in the record she finds no ID that looks like the automation account's.

The Claude Compliance API activity feed logs this as `group_member_removal_failed`, a failed request to remove members from the group in `group_id`:

```
GET /v1/compliance/activities?activity_types[]=group_member_removal_failed
```

Its optional `member_ids` array lists the members that the request attempted to remove, always as user IDs. Whether a member was a service account is established only once its removal succeeds, so the `svac_...` form used in `group_member_removed` does not appear here. Some of the requested members may also have been removed before the failure, so Mei checks who remains in the group instead of assuming it is unchanged.